"PIA house style" is the part of the practice profile template in Anthropic's privacy-legal plugin (claude-for-legal repository) that describes how a team writes privacy impact assessments (PIAs). It records the trigger for a PIA, such as new data collection or a new vendor, along with the typical depth and who signs off. The format and the template structure are extracted from the seed PIA, the reference assessment that the team supplies during the cold-start interview.